Paying between 1.5 and 2.8 times the price of Claude Opus 5.5 alone (at `medium` or `high` effort) bought a better score in every comparison on Anthropic's internal defect-search benchmark, a 22-million-token bug hunt on Claude Managed Agents. The costlier model reached mean F1 0.909 at `high` for $563 USD per run and 0.877 at `medium` for $378 USD. Even its `low` setting, 0.866 for $357 USD, exceeded the 0.850 of Claude Opus 5.5 at `high`. That model was Claude Fable 5.2 working alone, measured before its release.